The technical lead at a small insurance broker is setting up a Zoom app that will read and edit call center data. She has chosen the endpoints and now has to decide which permissions the app should request. A colleague suggests guessing the names from the paths.

The Zoom plugin for Claude, a partner-built plugin in Anthropic's knowledge-work-plugins repository, points her elsewhere. These permissions are called scopes, and the plugin's Contact Center reference says that in the Zoom Contact Center API scope names are defined per operation and are frequently granular. Its instruction is: "Check the API Hub operation page for the exact scopes before implementation."

In practice she lists each operation the app will call, for example `listAddressBooks` and `createAddressBook`, opens the Zoom API Hub page for each one, and records the exact scopes shown there before any code is written.